A newly hired engineer at a hedge fund inherits an old trade-booking repository that nobody has explained to him. His first ticket needs changes in many files at once.

Claude Code is the product that Anthropic's guide "The AI investment firm" describes for this work. Engineers use it in the firm's codebase, and they can reach it from four places: the terminal, a code editor, the browser, or Slack. He can ask Claude Code to map the repository so that he sees how it is laid out. He can also ask it to modernize the legacy code. For the ticket, Claude Code can turn it into a pull request with changes across many files.